Because Claude runs on a server, an Apple app that calls it through the Foundation Models framework depends on the framework's support for server-side language models, and that support starts with the OS 27 betas. A project therefore has to target watchOS 27, visionOS 27, macOS 27 or iOS 27, and it has to be built with Xcode 27. None of these has left beta. They make up the platform requirements of the Swift package named Claude for Foundation Models, which is also in beta.